Tired of patching a homegrown agent loop, a bookkeeping software company wants a ready-made agent service for month-end reconciliation. It already uses Amazon Bedrock, and one engineer would like the agent's commands to execute on the company's own servers, next to existing scripts.

Managed Agents (beta) is the service, and it runs on the Claude API, Claude Platform on AWS and Amazon Bedrock. It is not on Vertex AI or Microsoft Foundry. On Bedrock it takes a different SDK client and has fewer features, so code written for the Claude API won't transfer unchanged.

Running on the company's own machines calls for self-hosted sandboxes (beta), which exist only on the Claude API and Claude Platform on AWS. If that matters, the project belongs on one of those two rather than on Bedrock.